Amara maintains an open-source library. A contributor's Claude Code refuses to edit files outside the project, so she commits `"blockWritesOutsideWorkingDirectories": false` to the repository's `.claude/settings.json`. Nothing changes for him.

That result is expected. `permissions.blockWritesOutsideWorkingDirectories` (Claude Code v2.1.314 or later) is a Boolean accepted in user, project, local, or managed settings, and a `true` in any file the session loads turns the block on. A `false` means the same as leaving the key unset. A repository can therefore enable the block for itself but cannot cancel one the contributor set in his own settings.

To lift it, he removes the key from every settings file that sets it and restarts Claude Code. In a cloud session, Claude Code might not apply the key at all, since the file tools there run in a container that is itself the boundary.